HD Video Upscaler is a plugin listed in the Claude marketplace, at claude.com/marketplace/plugins/hd-video-upscaler. It works on video held in the user's MegaScenes library. The plugin takes a video from that library, upscales it, and then saves the result back to the same library, so both the input and the output live in the user's MegaScenes library.